# On-call runbook: throttling alerts from a Claude Tag API integration

**Applies to:** services calling the Claude Tag API, the beta API that Claude Enterprise organizations use to manage Claude Tag in Slack.

**1. Identify the budget.** The HTTP method tells you which of the organization's two budgets is involved.

| Budget | Methods | Burst | Refill |
| --- | --- | --- | --- |
| Reads | `GET` | 120 | 2 per second |
| Changes | `POST`, `DELETE` | 60 | 1 per second |

At either limit the response is `429 Too Many Requests`.

**2. Look at every caller.** All of the organization's keys share both budgets, so another script may be consuming the allowance. The organization's other Admin API limits are separate.

**3. Read the headers.** After the budget check, a response of any status reports on that budget through `anthropic-ratelimit-requests-limit`, `anthropic-ratelimit-requests-remaining`, and `anthropic-ratelimit-requests-reset`.

**4. If those headers are missing, look elsewhere.** A request refused before the budget check has none of them. Verify the key, its scope, and the request headers. Two organization-level causes have the same effect: an organization that doesn't have the API gets `404` on every request, and one that isn't enabled for changes or has a restricted compliance configuration gets an access error.

**5. Note whether the request sets up a channel.** That request can return `429` as a result of Slack's own rate limits.

**6. Confirm the recovery logic.** Whatever caused the `429`, the service should wait the number of seconds given in `retry-after` and then send the request again.